**What cache diagnostics does**

Cache diagnostics on the Claude API works by comparing consecutive requests. It looks at the prompt prefix, the leading part of the prompt, and finds the point where one request's prefix diverged from that of the request before it. According to Anthropic, this lets a developer see why a prompt cache missed instead of guessing what changed in a long prompt. The feature is out of beta and is used on Messages requests that opt in to it.